Claude Sonnet 5.6, Claude Sonnet 5.5, Claude Sonnet 5, and Claude Haiku 5.5 make up the Sonnet and Haiku models listed for async tools in Claude Managed Agents. Their IDs are `claude-sonnet-5-6`, `claude-sonnet-5-5`, `claude-sonnet-5`, and `claude-haiku-5-5`. Async tools are a beta feature that lets an agent carry on with other work while its tool calls run. These four models support it on the Claude API, Claude Models on Google Cloud (Anthropic managed), and Claude Platform on AWS.